A regional insurance broker is planning a JDK upgrade for next spring, and the team behind its quoting tool wonders whether adding Claude should wait until the move is finished. They fear writing the integration twice.

Waiting is unnecessary. The Anthropic Java SDK, the library that Java programs use to call the Claude API, needs Java 8 as a minimum and supports every later JDK. A call to Claude is written identically on each supported version, so lines like these survive the upgrade untouched:

```java
AnthropicClient client = AnthropicOkHttpClient.fromEnv();
Message message = client.messages().create(params);
```

Here `params` stands for a `MessageCreateParams` request. What can differ between JDKs is the surrounding Java. Anthropic's samples print with `IO.println()` from a bare `void main()`, which is JDK 25 style and has to be adjusted to compile on an earlier version.